Which classroom tasks suit AI, and how can a teacher use it responsibly while keeping students in mind? Anthropic offers pK-12 teachers training on these questions that is model-agnostic, meaning not tied to one AI model. The American Federation of Teachers co-created a train-the-trainer module, and Teach For America co-created the courses, which are called AI Fluency.